**Troubleshooting: no reply yet from Anthropic support**

*Symptom.* You messaged support about your Claude or Console account through the support messenger. Fin, Anthropic's AI support bot, passed the issue to the Product Support team, and you haven't seen an answer.

*First check: the right inbox.* The team emails its replies to the address on the Claude account you were signed in with when you started the conversation. Someone who has both a personal Pro account and a work account may be watching the wrong mailbox. If you opened the conversation while signed in to the personal account, the answer goes to the personal address. Every reply also appears in the support messenger, so you can look there as well.

*Second check: timing.* Support is asynchronous. A specialist investigates and then writes back in the same conversation, and response times vary by plan and by how severe the issue is.

*What not to do.* Don't open another request for the same problem. A second request creates a duplicate that has to be re-triaged, and that usually slows the answer down.

*Fix.* Reply in the conversation you already have. Either channel works, because chat and email are one conversation:

- Write a follow-up in the support messenger.
- Reply to a support email from that conversation.

Your reply moves the conversation back into the queue with its history intact, so what you already sent stays attached to it. You can close the chat window afterward without missing the response.